The `multiagent` field of a Claude Managed Agents agent covers three things: subagents, dynamic workflows and the advisor. It is an object, unlike `tools`, `mcp_servers` and `skills`, which are arrays. It sits at the top level of the agent definition next to `name` and `model`, and an agent can be created without it because the field is optional.